Between meetings, Ravi switched his clone to `main` to look something up. Later he typed `/steward` in Claude Code so that Claude would keep working on his open pull request, and nothing began.

A watch, which is Claude's ongoing work on a pull request, doesn't start unless the pull request's branch is checked out in that session. Ravi checks out his feature branch and types `/steward` again, with any base branch he named earlier.

His colleague Jun hit a neighboring problem on GitHub. Her branch was checked out, but it had no pull request yet, and `/steward` doesn't open one. When a GitHub branch has no pull request, the command to type is `/ship`, which opens it and starts the watch after its review.